Can an identity held in Okta be used to call the Claude API? It can when the identity is that of an Okta service application, because Anthropic supports federating those identities. The workload authenticates with a short-lived identity token from the organization's own identity provider, which here is Okta. The Claude Platform feature to configure for this is Workload Identity Federation, usually shortened to WIF.